**For the processing queue limit on Claude's Message Batches API, one submitted batch counts as one request, correct?**

No. In these rate limits, a "batch request" is a single part of a Message Batch, not the batch as a whole. You can put thousands of batch requests into one Message Batch, and every one of them counts toward the limit on how many can be in the processing queue at once. A batch holding 5,000 batch requests uses 5,000 of your allowance.

Each batch request occupies the queue until the model has processed it successfully. When working out how much more you can submit, count the individual batch requests still waiting across all of your batches.